**Reviewing a colleague's Python for our Claude agent. Why does one `case` have an `if` attached, and is this the right way to read the response?**

```python
for block in response.content:
    match block.type:
        case "thinking" if block.thinking:
            print(f"Update: {block.thinking}")
        case "tool_use":
            print(f"Tool call: {block.name}")
        case "text":
            print(block.text)
```

The loop is correct for a Messages API response requested with `thinking.display` set to `"updates"` and the `thinking-display-updates-2026-08-18` beta. It walks `response.content` and branches on `block.type`.

The `if block.thinking` part is a guard. Under this display setting the reasoning blocks stay empty, and the guard skips them, so only progress updates (Claude's short notes between tool calls) get printed. The other two cases print the tool's name from `block.name` and ordinary output from `block.text`.